A team may want its GitHub Actions workflow to run Terraform inside its own Claude API workspace while staying unable to alter the workspace, service account, issuer or rule behind that access. Those are organization resources, and a workspace-level scope doesn't reach them. With the Anthropic Terraform provider, this boundary comes from setting `oauth_scope = "workspace:developer"` on the federation rule that the workflow authenticates with.